**Test plan: history invariants for a batching agent on Claude Fable 5.1 (Python)**

*System under test.* A tool loop in the Anthropic Python SDK that sends `BATCH_NUDGE`, a one-sentence request to issue independent tool calls together, as a turn-scoped system message. That is a `role: "system"` entry with `clear_at: "next_user_message"`, available in beta under the header `mid-conversation-system-clear-at-2026-08-21`. Each test inspects the `messages` list that the loop builds.

**T1. Opening request.** Before the first call, `messages` has one entry, the user's request, such as "Summarize pyproject.toml and README.md." No nudge is present yet; it first shows up after the first batch of tool results.

**T2. One result per call.** Given a response with several `tool_use` blocks, the next user message contains the same number of `tool_result` blocks, and each `tool_use_id` equals the `id` of one call. All results travel in that single message.

**T3. Failed call.** Given a call for a file that does not exist, the matching result has an error text in `content` and `"is_error": True`. The call is not left unanswered.

**T4. Order of appends.** The user turn holds tool results only, and the nudge follows it directly:

```python
messages.append({"role": "user", "content": tool_results})
messages.append(
    {"role": "system", "content": BATCH_NUDGE, "clear_at": "next_user_message"}
)
```

**T5. Old copies survive.** After several rounds, every earlier nudge is still in its original position with its original text, and a new one sits at the end. This test guards against a tempting optimization: on Claude Fable 5.1, dropping or editing a cleared copy changes an earlier turn and invalidates the thinking blocks that came after it.